The fields of a `tool_use` block for a computer use or browser use toolset member in the Claude Messages API divide the work this way: `name` gives the member, `toolset_name` is `computer` or `browser`, and `input` holds the member's parameters without an `action` field. A browser screenshot call includes:

```json
"name": "screenshot",
"toolset_name": "browser"
```

Among tool results, only those for toolset members echo `toolset_name`.